**Question:** Does Claude translate? And is it equally reliable in every language?

**Answer:** Anthropic's Claude does translate. It knows more than a dozen languages and can translate between them. Its performance isn't uniform across them, though: Claude translates with varying degrees of success depending on the languages involved. English is its strongest language, and the reason is its training data. So you can ask Claude to translate between the languages it knows, but keep in mind that results may be better for some languages than for others, with English being where Claude is at its best.